**TypeScript, Claude computer toolset: which types do the `execute` parameters take in an override?**

Type `name` as `BetaComputerMemberName` and `input` as `BetaComputerMemberInput`. This applies when you override `execute` on a subclass of `BetaAbstractComputerToolset20260801`, the beta class for the computer use tool in the Claude TypeScript SDK. The two types come from a different module than the class does:

```typescript
import { BetaAbstractComputerToolset20260801 } from "@anthropic-ai/sdk/helpers/beta/toolsets";
import type {
  BetaComputerMemberInput,
  BetaComputerMemberName
} from "@anthropic-ai/sdk/resources/beta";
```

An `execute` override also counts as implementing `type`, `key`, and `hold_key`. The constructor will raise a configuration error unless you pass a `confirm` callable or turn those tools off with `configs`.